When a sales manager prepares for a 1:1 using Common Room data, any concern raised about the rep is meant to cite its number and to be measured only against that rep's earlier weeks. Other reps and the team are never the yardstick. Claude is told to say once that such items prompt a conversation and are not verdicts. They are the coaching flags of the Common Room plugin's manager-report skill, which allows them in 1:1 prep only.